**Q: I set `stream` to true in the Python SDK for the Claude API and now I'm stitching events together by hand. Is that how it's supposed to work?**

That's what the raw setting gives you. The `stream` boolean makes the API deliver the response incrementally as server-sent events, and when it is `true` the SDKs return a raw event stream.

In the TypeScript, Python and Ruby SDKs, the recommended way to stream is `messages.stream()`. That method sets `stream` for you and accumulates the events into the final message, so you don't have to assemble it yourself. Switch your Python code to `messages.stream()` and drop the manual `stream` flag.